**Q: How does the Anthropic TypeScript SDK get checked on things like Deno and Bun? And if one of those projects is failing, can I just flag it and move on?**

The anthropic-sdk-typescript repository has a dedicated command for this:

```sh
pnpm test:ecosystem
```

It runs `ecosystem-tests/cli.mts` against real runtimes and bundlers, including Deno, Bun, Cloudflare Workers, edge, browsers and TypeScript 5.0.

As for flagging, a project in that suite can be marked `knownFailure`, but with a condition. The repository's CLAUDE.md allows the mark only when the project's fix is already tracked, so a failure with no tracked fix shouldn't be given it.